A board-game rules assistant is licensed to many publishers. Its own logs say every call names a publisher, but the developer wants Anthropic's count of calls that arrived unlabeled.

On the Claude API and Claude Models on Google Cloud (Anthropic managed), a usage report measures this. Call the usage endpoint of the Usage and Cost Analytics API, grouping by user profile, the `uprof_` record that identifies each end customer:

```text
group_by[]=user_profile_id&limit=1000
```

Omit `time_bucket_width` and pick a short, recent range, such as one day. The API is in beta and needs a beta header.

The report has one row per user profile with usage, plus a row where `user_profile_id` is `null` for usage that named none. Page through the entire report, then compare the `null` row's `requests` with the total across all rows.